Every failed memory rebuild in a newsroom fact-checking assistant triggers the same alert, "job failed", which gives the editor-developer nothing to act on. The rebuilds are dreams, research-preview jobs in Claude Managed Agents that consolidate a memory store from past sessions, and a failed one carries an `error.type` worth putting in the alert. Three values concern the pipeline and the organization rather than the inputs:

| `error.type` | Cause |
| --- | --- |
| `timeout` | The pipeline ran past its runtime budget. |
| `internal_error` | The pipeline failed in a way that has no specific category. |
| `memory_store_org_limit_exceeded` | The organization reached its memory-store cap as the pipeline provisioned working storage. |

The last one points at the organization's memory-store count, not at the notes being reorganized. The set of known types is non-exhaustive, so the alert handler needs a fallback for values it doesn't recognize.